**New to this. Why do Zoom's Meeting SDK Android docs have both `add-features` pages and `custom-ui/default-ui` pages?**

The Zoom plugin for Claude, in the anthropics/knowledge-work-plugins repository, flags exactly this in the contradiction and drift notes of its Meeting SDK Android versioning reference. It observes that Zoom's Meeting SDK Android docs contain both legacy and current path variants, and it gives the `add-features` sections versus the `custom-ui/default-ui` sections as the example. So when you browse those docs, expect older and newer path structures side by side. The observation comes from the docs tree that was current when the plugin's reference was crawled.